**Why a Claude sign-in returned no refresh token**

An app using the sign-in with Claude beta may get a token response with nothing to refresh with. This happens when the sign-in didn't include the `offline_access` scope, which is the condition for receiving `refresh_token`. **Offline access** must first be turned on in the app's **Permissions** tab. Once a refresh token does arrive, its remaining lifetime in seconds is given by `refresh_token_expires_in`, a field that appears only alongside a refresh token.